Hana runs product for a language-learning app and wanted a short cheat sheet taped beside her monitor, listing what she could type to start each kind of task with Claude.

Anthropic's Product Management plugin gives her seven slash commands, typed with a leading slash:

- `/write-spec` writes a feature spec or PRD (product requirements document) from a problem statement.
- `/roadmap-update` updates, creates or reprioritizes a roadmap.
- `/stakeholder-update` generates a weekly, monthly or launch update.
- `/synthesize-research` synthesizes user research from interviews, surveys and tickets.
- `/competitive-brief` creates a competitive analysis brief.
- `/metrics-review` reviews and analyzes product metrics.
- `/brainstorm` works through a product idea, problem space or strategic question with a thinking partner.

Those seven lines make up her whole sheet. The plugin is primarily designed for Cowork and also works in Claude Code.